**Q: Ways to split docs for RAG? Short list please.**

For a RAG (Retrieval Augmented Generation) pipeline on the Claude API, there are three main approaches to chunking, which means breaking documents into pieces:

- **Size-based chunking** divides the text into strings of equal length.
- **Structure-based chunking** follows the document's own headers, paragraphs and sections.
- **Semantic-based chunking** builds chunks from groups of related sentences, using natural language processing to judge how related consecutive sentences are.

Alongside those three, **sentence-based chunking** is a practical middle ground. It splits the text into individual sentences with regular expressions and groups them into chunks, with optional overlap.